The finance lead at an event ticketing startup spots failed entries in last night's bulk job of attendee emails. Those entries had been flagged for a concert venue to pay through its own Claude organization. He asks engineering whether the venue is owed a refund, or whether the cost bounced back to the startup.

Neither happened. The flag comes from Linked billing, a beta feature of Claude Platform OAuth that lets a customer's organization pay for usage in your product. Message Batches can't bill a linked customer, so the Claude API refuses a batch request marked that way and gives it an `errored` result with an `invalid_request_error`. Nobody is billed for that refused request: not the venue, and not the startup.

The batch's other requests, sent as self-paid, ran and are billed to the startup as usual.